A self-hosted Claude Managed Agents server that fails to start right after email settings were pasted into its settings file may have a duplicated block. The example email configuration includes a block holding `url: https://cma.example.com`, the link target for alert emails, and the file may have had that block already. Two `console` sections stop the server from starting. The fix is to keep the existing `console` section and add `url` to it.